Aisha, a developer supporting a construction estimator, notices that her app sends the same long specification PDF every time the estimator asks a follow-up question. She also needs a way to collect the cost spreadsheet that the agent produces at the end.

The Files API on the Claude Platform handles both directions. It is storage for the documents an agent reads and writes. A developer uploads a PDF or spreadsheet once, references it by ID in later requests instead of re-sending it, and downloads the files the agent creates. Aisha would upload the specification a single time, keep the ID, point each follow-up request at that ID, and download the finished spreadsheet afterward. Anthropic made the Files API generally available together with computer use and the Skills API.